**A 400 after pasting too much into a label**

Lucas writes test automation for a mobile banking app. To debug faster, he began copying whole stack traces and dozens of environment details onto each job in his self-hosted environment. Short labels had saved without trouble, but these requests fail with HTTP 400.

He is calling Update Work Item, the beta Claude API endpoint `POST /v1/environments/{environment_id}/work/{work_id}`, which patches the metadata of a work item (a unit of work in a self-hosted environment). It answers with status 400 and the error code `invalid_metadata` when `metadata` has too many keys, contains a key or value that is too long, or uses a reserved key.

Lucas does not have to guess which case applies. He confirms the code in `error.details.error_code` of the response body, then reads the error message, which names each problem, and trims or renames the offending entries.